**Q: pandas or openpyxl for Excel work? And which `read_excel` options matter?**

It depends on the task. The xlsx skill in the excel-demo of anthropics/claude-agent-sdk-demos calls pandas best for data analysis, bulk operations and simple data export, and openpyxl best for complex formatting, formulas and Excel-specific features.

For `pd.read_excel`, the skill recommends three options. `dtype` specifies data types to avoid type-inference issues, `usecols` reads only specific columns of a large file, and `parse_dates` handles date columns properly.

```python
import pandas as pd

pd.read_excel('file.xlsx', dtype={'id': str})
pd.read_excel('file.xlsx', usecols=['A', 'C', 'E'])
pd.read_excel('file.xlsx', parse_dates=['date_column'])
```